**Skills, slash commands, agents: how do I test each one in a new Claude Code plugin?**

Anthropic's `/plugin-dev:create-plugin` workflow, from the plugin-dev plugin, recommends a different method for each in Phase 7. To test a skill, ask questions that use the trigger phrases written in the skill's description and see whether it loads. To test a user-invoked skill, which is a skill that acts as a slash command, run it with various arguments using this form:

```
/plugin-name:skill-name
```

To test an agent, create scenarios that match the examples given for that agent and confirm that it triggers on them.